**`CrashLoopBackOff`: is the tunnel client's log enough?**

*A new pod of our Claude Enterprise MCP tunnel (Helm) is in `CrashLoopBackOff`. I've only looked at `tunnel-client`, without any flags, and found nothing useful.*

Add `--previous`, and read the proxy container's log as well as the tunnel client's:

```bash
kubectl -n mcp-tunnel logs <pod> -c tunnel-client --previous
kubectl -n mcp-tunnel logs <pod> -c mcp-proxy --previous
```

Correct the value that the error names, then apply the change. Replace `mcp-tunnel` with your install name if you chose another one.

Confirm the exact status before you start: a pod in `Init:CrashLoopBackOff` is diagnosed from the `check` container instead. Either way, fix the rollout immediately, as the old pods keep serving only until a restart.